A user-defined tool can fail when your code runs it: a `search_database` call, for instance, might not complete. With the Claude API, the failure is reported back as the tool's result, so that a model such as Claude Opus 5.6 can react. The typical reaction is to recognize the problem and attempt another route or request clarification. To report it, write an error message that explains what went wrong and set `"is_error": true` on the `tool_result` that carries the message.